A model's resolution tier determines the edge limit and visual-token limit that the Claude API uses when it resizes an image, and code that rescales Claude's coordinates must use the same pair. In the Python helper below, the standard tier is `max_edge=1568, max_tokens=1568`, which are the defaults, and the high-resolution tier is `max_edge=2576, max_tokens=4784`. Choose the pair for the model you actually called. Limits from the other tier produce incorrect resized dimensions, and every coordinate moves without any error being raised.

```python
import math


def count_image_tokens(width: int, height: int) -> int:
    return math.ceil(width / 28) * math.ceil(height / 28)


def resized_size(
    width: int,
    height: int,
    max_edge: int = 1568,
    max_tokens: int = 1568,
) -> tuple[int, int]:
    def fits(w: int, h: int) -> bool:
        return (
            math.ceil(w / 28) * 28 <= max_edge
            and math.ceil(h / 28) * 28 <= max_edge
            and count_image_tokens(w, h) <= max_tokens
        )

    if fits(width, height):
        return (width, height)
    if height > width:
        resized_h, resized_w = resized_size(height, width, max_edge, max_tokens)
        return (resized_w, resized_h)

    aspect_ratio = width / height
    lo, hi = 1, width
    while lo + 1 < hi:
        mid = (lo + hi) // 2
        if fits(mid, max(round(mid / aspect_ratio), 1)):
            lo = mid
        else:
            hi = mid
    return (lo, max(round(lo / aspect_ratio), 1))
```